**Q: Which threads in a Managed Agents session are excluded from async tools?**

Two kinds: an advisor's thread and the thread of an outcome evaluation. Async tools don't apply to either one in Claude Managed Agents (beta), even though advisors and defined outcomes are both supported in a session that has async tools. There is a related effect on the thread that asks for advice. While it consults an advisor model, its status remains `running`, and a message can wait for the advice. If a message seems slow to be picked up during a consultation, that wait is a possible cause.